The technical lead at a young software company has to estimate how long it would take to connect her product to a new language model. She is looking for a real company's experience as a reference point.

Anthropic's case study on Crunched offers one. Crunched, an AI Excel analyst for finance and consulting professionals, implemented its Claude integration in less than a day, according to the case study. The figure covers the integration and not the whole product. Crunched had built its context searching and management system, which gathers the right information from a workbook for each task, before Claude Sonnet 4.5. It also builds its own financial and Excel-specific knowledge on top of Claude, and it evaluated multiple LLMs before choosing Claude.